The `verify` tags in the `/chronology` skill of Anthropic's litigation-legal plugin (repository anthropics/claude-for-legal) are `[web search — verify]` and `[model knowledge — verify]`, which mark timeline entries that can't be traced to a retrieved document. According to the skill, entries tagged `verify` carry higher fabrication risk than document-sourced entries and should be checked first. It tells Claude never to strip or collapse the provenance tags, describing them as counsel's fastest signal about which entries to verify before pulling them into a brief or a statement of facts.